**What does a cURL call to upload a new plugin version for our organization look like?**

Use the Claude API's Create Plugin Version endpoint, a POST to `/v1/organizations/plugins/{plugin_id}/versions`:

```bash
curl https://api.anthropic.com/v1/organizations/plugins/$PLUGIN_ID/versions \
    -H 'Content-Type: multipart/form-data' \
    -H 'anthropic-version: 2026-10-21' \
    -H "Authorization: Bearer $ANTHROPIC_API_KEY" \
    -F 'files[]=@/path/to/file'
```

`$PLUGIN_ID` is the Plugin's ID, prefixed `plugin_`. The key must be an Admin API key with the `write:plugins` scope, and the Plugins API is available to Claude Enterprise organizations only. The uploaded files must include the manifest, `.claude-plugin/plugin.json`, and the manifest's `name` must equal the Plugin's `name`. Only a Plugin in a `manual` marketplace takes uploads; one synchronized from a repository gets its versions from that repository. The new version becomes the one served to members unless the served version has been pinned.